**Can tool result clearing start after a certain number of tool calls? Token counts are hard for me to reason about in my Claude agent.**

Yes. The `trigger` option of `clear_tool_uses_20250919` decides when this Claude API context editing strategy activates, and it accepts a value in either of two units: `input_tokens` or `tool_uses`. Pick `tool_uses` when counting calls is more natural for your agent. The token form looks like this:

```json
{
  "type": "clear_tool_uses_20250919",
  "trigger": {"type": "input_tokens", "value": 30000}
}
```

Clearing of old tool results starts once the prompt exceeds the threshold. When `trigger` is left out, the threshold is 100,000 input tokens. The object belongs in the `edits` array of `context_management`, and the request needs the beta header `context-management-2025-06-27`.